# Decision guide: ask Claude for a design or a deck?

In Claude Desktop on third-party (3P), the Design feature makes designs such as wireframes, and the Slides feature makes slide decks. Where the result has to go next usually settles the choice.

| Need | Design | Deck |
| - | - | - |
| PowerPoint file | No | Yes |
| PDF or HTML | Yes | Yes |
| PNG | Yes | A slide, in 6.28899.2 or later |
| Pages, files, and uploads together | **Entire project (.zip)** | Not among the deck formats |
| Google Slides | No | No |
| **Hand off to Claude Code** | Yes | No |
| Send to another app | In 20.10192.0 or later | No |

**Choose a design when something will be built from it.** Users who have Code sessions on the computer can click **Hand off to Claude Code** in the design's menu. The **Code** tab opens with a prompt that asks Claude to build the design. A design is also the only kind that can be sent to some other apps, such as Canva, Gamma, or Miro.

**Choose a deck when the audience expects PowerPoint or a video.** In 20.3155.0 or later, a deck plays a YouTube, Vimeo, Loom, or Google Drive video whose link a user pastes onto a slide. Videos are on by default, though some organization settings replace playback with a link. The device must reach the video site's hosts, because the player loads directly from that site.

**Two needs fit neither kind.** Designs and decks can't be shared with other users, so an exported file is the form to pass along. They also can't use connectors.